**Q: I've connected my tools in Claude.ai. Is "summarize my project" enough of a prompt to get a good tracker?**

It's too loose. A status-tracker prompt works best when it is specific about two things: what you need tracked and where Claude should look. Name each source, and narrow it with a time range, search term, channel or folder. For a project called Project Hermes, the source list could read:

```
Pull information from:
- Gmail (past 2 weeks, search "Project Hermes")
- Slack #hermes-sprint channel
- Google Drive "Project Hermes" folder
- Recent calendar meetings
```

Follow that list with the details you want for each task, such as its owner, status and blockers, so Claude knows what to extract from those places.